**Reviewing a teammate's Python PR. It sets `"value": secret` on the `Authorization` header of a Claude Tag Bundle credential. Approve?**

Ask for a change if the service expects the Bearer scheme. For a credential of type `bearer`, which holds an API key or token sent in an HTTP header, each `value` must be the header's whole value, scheme included. The `auth` argument to the Python SDK's `create` call should read:

```python
auth={
    "type": "bearer",
    "headers": [{"name": "Authorization", "value": f"Bearer {secret}"}],
}
```

The mistake is worth catching in review, because the Claude Tag API doesn't try the secret against the service, and its responses list header names without values. The API is in beta and available to Claude Enterprise organizations only.